A result that closes a Model Context Protocol (MCP) `subscriptions/listen` stream needs metadata beyond the general `ResultMetaObject`, because it has to identify the stream. Version 2026-07-28 adds the key `io.modelcontextprotocol/subscriptionId` for this and makes it required. Keys in this metadata stay subject to every naming rule that `MetaObject` sets. The extended type, used for `_meta` in `SubscriptionsListenResult`, is named `SubscriptionsListenResultMetaObject`.